Divide the total cost of a run by 113 and the result is the per-task price that Anthropic reports for one of its coding benchmarks, because 113 is how many tasks the set holds. Those tasks are original, long-horizon engineering problems spread over five languages, with programs serving as the verifiers. Where a single Claude model was swept across effort levels, every point comes from just one run, and its cost is a cache-aware approximation built from token counts. These conventions apply to DeepSWE.